A finance lead at a logistics company keeps a spreadsheet of guesses about which internal plugin drives most of the company's Claude Code spend. Nobody can confirm the numbers, and the platform team suspects one review subagent is the culprit.

Claude Code's OpenTelemetry export answers this with the `claude_code.cost.usage` metric. Once telemetry is enabled with `CLAUDE_CODE_ENABLE_TELEMETRY=1` and a metrics exporter such as `OTEL_METRICS_EXPORTER=otlp`, the team can group that metric by `skill.name`, `plugin.name`, or `agent.name` to see which skill, plugin, or subagent type the spend belongs to. The same metric shows how usage trends across teams or individuals, and it surfaces high-usage sessions that are worth optimizing.

The finance lead should treat the result as an estimate. Claude Code's cost metrics are approximations and are not official billing data, so they suit ranking the plugins against each other but shouldn't replace the official figures in a report.